Two minutes of a new law clinic student's onboarding are set aside for habits of checking work before relying on it. The student hears that outputs are starting points, that citations need verifying, that jurisdiction-specific details need checking, that uncertainty flags call for follow-up, and what the clinic's supervision process reviews. This segment is Part 4, "Verification habits", of the `/ramp` skill, the semester onboarding walkthrough in the legal-clinic plugin found in Anthropic's claude-for-legal repository.